After listing its findings, the Claude Code command `/claude-api prompt-audit` proposes edits as a diff, so the developer reviews a patch and not a rewrite. One hunk from a support-desk prompt for Claude Opus 5:

```text
-After any refund or escalation, verify twice before submitting: re-fetch
-the order, re-check every figure in your reply against the fresh lookup,
-and review the reply a second time for errors.
+Before submitting a refund or an escalation, re-fetch the order and confirm
+every figure in your reply matches the fresh lookup.
```

The command also lists what it deliberately left alone. In this example that was the refund window, the tone requirement, and the quality bar.